**Removing a handoff between subagents**

When one subagent passes work to another, a summary can get lost in that handoff. Turning the two into a single agent takes the handoff away, and the lost summary goes with it. This is the reason Anthropic's single-agent-loop-kit, a starter kit for moving multi-agent systems toward one agent loop, gives for its step 2, "Merge two subagents".